**If our admin pulls access to the default model on Bedrock, my Claude Code session just fails, right?**

That changed in Claude Code 2.1.285. When an admin removes access to the default model, Bedrock and Vertex AI sessions now switch to an older available model of the same tier instead of failing. Session titles and summaries fall back along with it.

The release also adjusted the model checks that run at start-up on Bedrock and Vertex. Models your account cannot use are remembered for up to a day, where previously they were re-checked on every launch.